Unpaid rent is one risk that a residential landlord in Spain may face, and legal problems are another: disputes over a tenancy, claims for property damage, and issues with repair and maintenance services, neighbours or owners' associations. One ARAG product pairs protection against unpaid rent with legal assistance for these and other landlord-related issues, with the General and Particular Conditions governing its cover, limits, deductibles and exclusions. The product is ARAG Home Rental, which users can explore through the ARAG Spain connector for Claude.